**The quality convention line in the daily production report**

The `daily-production-report` skill in Anthropic's Claude for Manufacturing plugin tells Claude to state, on every run, which quality convention was used, as one line under the table. There are two cases:

- The export has a rework column: *quality = good ÷ (good + scrap + rework), first-pass yield.*
- The export has no rework column: *quality = good ÷ (good + scrap); no rework column, so first-pass yield could not be applied.*

The caveat about a missing column belongs to the second case only.